Joy owns a small print shop that runs payroll through Gusto and tracks staff card spending in Expensify. She worries about preparing a contractor form twice and about expenses with no receipt.

The tax-season-organizer skill in Anthropic's small-business plugin can draw on both tools. Gusto supplies payroll actually run: wages, withholdings and contractor payments. Quarterly estimates then stop guessing at payroll figures, and 1099 prep can reconcile contractor payments against what Gusto already filed. If Gusto shows a 1099 was already issued for a payee, Claude flags it rather than double-preparing.

Ramp and Expensify add card spend and expense detail for the deduction side of the quarterly estimate, plus vendor payment detail that helps confirm the 1099 list is complete. Expensify's receipt filter finds expenses that will not survive substantiation, which the skill calls the flag an accountant most wants before filing.